The seasonality reference, `reference/seasonality.md`, is a file in the inventory-planner skill of Anthropic's Small Business plugin, which is published in the GitHub repository anthropics/knowledge-work-plugins. It covers three things: when Claude should adjust an inventory order for the season, when it should ask the business owner instead, and how it should state which of the two it did.